Playbooks, risk frameworks and what the team calls the Legal Constitution are baked into the version of a Claude Cowork plugin that Anthropic Legal runs internally. Customization matters here, since Anthropic's guide says the plugin starts out generic and becomes good once customized. The guide finds nothing proprietary in it, remarking, "It's system instructions, not case law." That is the stated reason the Legal plugin is published as open source on GitHub next to the other knowledge-work plugins.